**Q: Claude Tag on our self-hosted environment shows "Still waiting for available capacity". That's Anthropic's capacity being busy, right? So we just wait it out?**

Not on a self-hosted environment. Busy capacity that needs no action is the explanation for Anthropic-hosted environments. In your setup, the message means that no runner has claimed the session yet. The session was created and now sits in the environment's queue, where it stays until a runner claims it. Your job is to find out why no runner is picking it up; the Troubleshooting part of the self-hosted environments guide covers that. Once a runner claims the queued session, it starts. Meanwhile, have users reply in the same thread, since a new thread only queues a second session behind the first.